`invalid_request_error` is the error Claude Managed Agents (beta) returns when a `github_repository` resource, which mounts a repository in a session, has a `url` in an unsupported form. The supported form is HTTPS, `https://github.com/<owner>/<repo>`, with no `.git` suffix. An SSH URL is rejected, and so is an address such as `https://github.com/org/repo.git`. Writing it as `https://github.com/org/repo` matches the required form.